**Q: We automate most of our workload identity federation setup on the Claude API with an `org:admin` OAuth token. Are there issuers that this token alone might not be able to update?**

Yes, there can be. A federation issuer is the external OIDC identity provider your organization trusts, and federation rules sit under it, each with a scope. What matters is the scope of the rules that the issuer backs. If it backs a rule with any scope other than `workspace:developer` or `workspace:inference`, updating it may require a Console session. So before scripting a call to the beta Update Federation Issuer endpoint (`POST /v1/organizations/federation_issuers/{federation_issuer_id}`), look at the rules depending on that issuer. Switching to an Admin API key is not a workaround, because this endpoint does not accept those keys at all.